**Worked example: a budget question in growth-pulse**

Suppose a shop owner using Anthropic's Small Business plugin asks, "Where should I spend next month." The owner has Shopify, Stripe and HubSpot connected, along with campaign data. The growth-pulse skill treats this wording as a scope variant, meaning a slice of the report in place of the whole. This slice consists of channel trend and campaign return, and the three closing actions are weighted toward budget. Other questions get other slices: "What's selling" returns product performance only, and "How did the campaign do" returns campaign return plus the sentiment check.

The first difficulty in this example is revenue. An order placed in Shopify and settled in Stripe shows up in both systems, yet it is one sale. The skill tells Claude to pick one revenue source and name it, so the channel trend would state which system it was built from and would not add the two together.

Open deals in the CRM raise the second difficulty. Their forecast value is not revenue, and the skill puts the principle this way: "Deal values are hopes; invoices are facts." If the answer mentions both kinds of figure, each one is labeled as what it is.

The third difficulty is a campaign with recorded spend whose revenue cannot be traced. Claude is not to assign it revenue on a guess. The campaign return view says that attribution is unavailable for that campaign. The skill's stated reason is that "Fake attribution has moved real budgets," and a budget is what this owner is about to decide.